**Dismiss stale pull request approvals when new commits are pushed**

**Dismiss stale pull request approvals when new commits are pushed** is a GitHub setting that you turn on as the first step of turning off Claude Approvals, the check that reports who still has to approve a pull request. Enable it wherever GitHub requires approvals. Without it, GitHub can continue to count Claude's approving review after a new push, until you dismiss that review yourself in the last step of the shutdown.